**Two edits to the same Claude Tag Bundle**

Suppose two administrators each send new `instructions` for the same Claude Tag Bundle, one of the named sets of access Claude uses in Slack. Order settles the outcome, and the text from the second request is the one that remains. That is how the Claude API's beta Update Bundle endpoint behaves: between two updates, the later one takes precedence.